**Working with thousands of tools**

An application on the Claude API can have a tool collection that numbers in the thousands. For a collection of that size, Claude can discover tools and load them as they are needed. The tool that enables this runs on Anthropic's infrastructure, and the developer writes no handler code for it. It is the tool search tool, `tool_search`, which is one of the server tools.